**Checking how a telemetry destination responds**

To find out how an organization's OpenTelemetry destination answers, the Claude API can deliver a single span called `anthropic.test`, carrying the headers registered for that destination, and pass back the reply. Only one attempt is made; nothing is retried. Tests of one destination should be spaced 10 seconds apart, since an earlier repeat may receive status 429. The call is `POST /v1/organizations/telemetry_destinations/{destination_id}/test`, named Test a Telemetry Destination.